Folders and applications on a person's own computer are out of reach for Claude Cowork on web and mobile; access to them comes from the desktop app. Anthropic recommends beginning there when the work is kept locally. Installing it is otherwise optional, since Cowork, where Claude completes multi-step tasks for the user, can be used from the web or a mobile device.